Architects query a building-code lookup tool whose system prompt holds hundreds of pages of regulations, cached to keep each question inexpensive. The developer assumed a retry on a different Claude model would reuse that cache, yet retries after refusals show large `cache_creation_input_tokens` counts.

The assumption was wrong because every model has its own prompt cache. The fallback model has to have the conversation written into its cache, and cache writes cost more than cache reads.

Applications that cache long system prompts or long conversations are what fallback credit is for. It is in beta on the Messages API. With `fallback-credit-2026-07-01` sent on both requests, the refusal returns a token, and a retry carrying it as `fallback_credit_token` pays the read price for the portion the first model read from cache. Send the same request to a permitted fallback model within 5 minutes.